To learn why Claude Code couldn't reach a Model Context Protocol (MCP) server, look for the HTTP status or error code and the error text the server returned. A missing header or a rejected token is often named directly in that text. Claude Code attaches this information to the `Failed to connect` status, and you can read it with `claude mcp list` or `claude mcp get <name>`, where `<name>` is the name you gave the server. The detail is available from v2.1.219 onward; on earlier versions `Failed to connect` appeared with nothing beyond the status itself.